**Q: How does an attacker corrupt the knowledge base an agent searches for answers?**

The attack is RAG poisoning, where RAG stands for retrieval-augmented generation. Anthropic's "Zero Trust for AI Agents" guide says it introduces malicious data into vector databases, and names three routes: poisoned sources, direct uploads and over-trusted pipelines.

Once the bad data is stored, the AI agent retrieves the contaminated context while answering queries. The guide lists two results: the agent produces false answers, or it executes targeted payloads. RAG poisoning is one of the memory and context poisoning threats that the guide describes.